**Profiling Claude API spend from Claude Code**

Lowering what an existing project spends on the Claude API can involve caching, token hygiene, batch, effort and model choice. Claude Code 2.1.247 introduced a command that profiles the spend and then goes through those levers, making one measured change at a time. It belongs to the `/claude-api` skill, which in 2.1.247 also came to cover the Admin API (organization members, invites, workspaces, API keys, rate limit reports, workload identity federation, CMEK). The command is typed as `/claude-api cost-optimize`.